A non-root process and a key file with mode `0600` are the combination behind one proxy failure in a Claude Platform MCP tunnel stack (research preview). The proxy container cannot read its TLS key, so it exits, and the message it leaves is `open /data/tls.key: permission denied`. Changing the file's permissions resolves it, and the command to run is `chmod 644 data/tls.key`.